Account binding applied to the thinking blocks of Claude Fable 5.2 (`claude-fable-5-2`) and Claude Mythos 5.2 (`claude-mythos-5-2`) from their launch on November 9, 2026. A thinking block from either model worked in two places only: the account that produced it, or an account linked to that one. An account with no link to the producing account could not use the block.